**We have a dozen repos and I'm tired of copying Claude Code config between them. `--add-dir` doesn't bring most of it along. What should I do instead?**

Claude Code gives you three ways to share configuration across projects:

- **User-level files.** Anything placed in `~/.claude/agents/`, `~/.claude/output-styles/` or `~/.claude/settings.json` is available in every project you open.
- **A plugin.** Package the configuration as a plugin and distribute it so that teams can install it.
- **Launching from the config directory.** Run Claude Code from the directory that contains the `.claude/` configuration you want.

User-level files suit your own setup, and a plugin fits when teammates need the same configuration. `--add-dir` falls short here because an additional directory grants file access and isn't a full configuration root.